A jewellery maker is used to writing terse prompts that simply point at a tagged reference photo, and now she is switching to a cheaper video model for a silent product shot. With Seedance 2.0 R2V (reference-to-video) she could lean on a tag like `@Image1`. According to the QuickDesign skill for @quickdesign/cli, Kling 3 Pro has no `@Image1` reference grammar. Because of that, descriptive prompts carry more weight with Kling 3 Pro than with Seedance R2V, and the skill's advice is short: "Be more verbal." In practice she passes her one photo as `--image` and spells out in words what a tag might have covered, such as a thin gold ring with a small green stone resting on dark velvet, before adding the motion and the aspect ratio.